Two levers go untested in an eval-based latency search on a Claude API workload, each for a financial reason. The first would push the cost of each task past the limit per task. The second could not be covered by the budget approved for measuring. Both rows of the options table show the status "not tried", but their reasons differ: the first lever is entered as "above your cost limit", with its price, and the second as "out of budget".